**Reaching the Claude process over a remote connection in Python**

When a local subprocess is not the right channel and a Python Agent SDK application must talk to the Claude process another way, for example remotely, it implements a custom transport. This carries a maintenance cost, because the API is low-level and internal. Future releases may alter the interface, and your class must then be brought in line with it. The abstract base class to extend is `Transport`, imported from `claude_agent_sdk`.

```python
from claude_agent_sdk import Transport


class RemoteTransport(Transport):
    ...  # implement the abstract methods
```